**Approving a higher spend limit without emailing the member**

An admin may want to raise a member's usage credit cap while skipping Anthropic's approval email. Setting `suppress_notification` to `true` in the request body achieves that, and the new cap is sent beside it as a quoted string in minor units:

```bash
curl -X POST "https://api.anthropic.com/v1/organizations/spend_limit_increase_requests/slir_01AbCdEfGhIjKlMnOpQrSt/approve" \
-H "x-api-key: $ANTHROPIC_ADMIN_KEY" \
-H "content-type: application/json" \
-d '{"amount": "75000", "suppress_notification": true}'
```

The path shown is the `/approve` action for spend limit increase requests in the Claude Enterprise Admin API, a public beta open to Enterprise organizations that have enabled usage credits. Use an Admin API key holding `write:spend_limits`.